`event_deltas[]`, the query parameter that requests live previews on a Claude Managed Agents (beta) stream, accepts exactly two values: `agent.message` and `agent.thinking`. Supplying anything else returns a 400 error, and a 400 that names `event_deltas` points to such a value. Repeat the parameter once for each event type. This request uses both accepted values, with the brackets percent-encoded as `%5B%5D`:

```
GET /v1/sessions/{session_id}/events/stream?event_deltas%5B%5D=agent.message&event_deltas%5B%5D=agent.thinking
```

A request with more than 100 values also returns a 400.